Review a "connect Claude" feature for existing accounts by asking four questions. Does it begin with a submitted form using `POST` instead of an ordinary link? Is there a cross-site request forgery (CSRF) token bound to the session? Is the redirect a 302 or 303, given that a 307 would forward what the form contained? Where a Content Security Policy `form-action` directive exists, does it list `https://auth.claude.com`? All four should be answered yes before a logged-in user can add Sign in with Claude, which is in beta.